Suppose a private MCP server sits in front of your company wiki, and your Claude Managed Agents (beta) agent uses a self-hosted sandbox. The worker program runs bash, file, and custom tools within your network, yet the connection to MCP servers comes from Anthropic. To reach that server, you can use an MCP tunnel, which works with a cloud environment too. You must request access to this research preview feature, and only the Claude API offers it.